A PHP developer at an online ticketing company runs an agent on Claude Sonnet 5.5 that upgrades old checkout modules. Long jobs stop partway through a file, although the visible output looks well under the cap that she calculated from typical file sizes.

The cap is `max_tokens`, written `maxTokens` in the PHP and Java SDKs and `MaxTokens` in C# and Go. Her calculation missed the model's thinking, which counts toward that limit even when the thinking content isn't returned. The limit needs room for both the thinking and the reply.

For agentic coding, meaning multistep code work that the model carries out with tools, set the limit on Claude Sonnet 5.5 to 128,000, the model's maximum. In her PHP code, that means giving `maxTokens` the value 128000. Stream the response as well, since streaming is recommended together with that setting.